A credential without the developer role or higher can't write a zero data retention (ZDR) eligibility mark to a Claude API user profile, a beta operation under `platform-efs-attestation-2026-11-05`; the update returns `403`. The same status appears when the organization isn't able to mark end customers (its own customers). Verify two things then: the Platform Zero Data Retention terms were accepted, and the credential comes from the organization that serves those end customers. Retrying is the response to a failed access check on Anthropic's side, which is reported as `503`.